**I'm building a Streamable HTTP MCP client. I open a GET for server notifications, right? What should come back first?**

Under SEP-2575, the Model Context Protocol proposal created 2025-06-18, you use POST, because the HTTP GET endpoint for server-to-client messages is removed. Send a `SubscriptionsListenRequest` (method `subscriptions/listen`) via `POST`. The server answers with an open SSE stream with `Content-Type: text/event-stream`. The first JSON-RPC message on it MUST be a `SubscriptionsAcknowledgedNotification` (method `notifications/subscriptions/acknowledged`), which confirms the subscription is established and lists the notification types the server has agreed to honor. SEP-2575 records the design as accepted, so consult the current MCP specification for authoritative requirements.